Work that your own application performs on an agent's behalf does not need network access from the environment. For a support agent on Claude Managed Agents (beta), the order lookup runs in your application, so only the help center that `web_fetch` reads has to be reachable. In Python, express that as a cloud config with `limited` networking and pass it to `client.beta.environments.create`:

```python
config = {
    "type": "cloud",
    "networking": {
        "type": "limited",
        "allowed_hosts": ["help.example.com"],
    },
}
environment = client.beta.environments.create(
    name="support-agent",
    config=config,
)
```